**Q: If revenue can't be tied to a campaign, what does a good growth-pulse answer actually say?**

In the growth-pulse skill of Anthropic's small-business plugin, the model answer reports what is known (spend, leads, cost per lead), explains why revenue attribution is missing, and proposes a fix:

```
Paid social: USD 3,200 spend, 47 leads at USD 18 each. Revenue attribution unavailable —
the CRM isn't capturing source on closed deals. Cost per lead is solid; whether
those leads convert is the open question. Turning on source tracking would
answer it next month.
```

Here the cause is that the CRM doesn't record the source on closed deals, and the remedy is turning on source tracking. The skill states its principle this way: "An honest gap with a fix is more useful than a confident fake number."